# Test plan: negative cases for a Claude analytics client

This plan covers a client for the Usage and Cost Analytics API (beta; `anthropic-beta: analytics-usage-cost-2026-08-24`). Each case sends a request that is wrong or unusual and states the expected outcome.

| Case | Request | Expected |
|---|---|---|
| 1 | `models[]=claude-opsu-5-6` | No error, no matching usage |
| 2 | `models[]=claude-opus-5-6&models[]=claude-sonnet-5` | Both values accepted |
| 3 | `group_by[]=organization_id` with a key that isn't a parent organization's | Error |
| 4 | `organization_ids[]` filter with the same key | Error |
| 5 | `group_by[]=rbac_group_id` where teams aren't available | Error |
| 6 | `group_by[]=claude_project_id` from a Claude Console organization | `400` |
| 7 | `group_by[]=model` over a range with code execution usage | Some rows have `model: null` |

**Cases 1 and 2** confirm the query builder. List filters need brackets and one repetition per value. Because a misspelled model passes silently, the client should validate names itself.

**Case 4** needs the right spelling in each SDK wrapper: `organization_ids` is `organizationIds` in Java, `organizationIDs` in PHP, `OrganizationIds` in C#, and `OrganizationIDs` in Go.

**Case 6** should be repeated as a filter, with project tags, and from a Claude Enterprise organization that lacks access to project tags; all return `400`. Requests that include chat and session tags fall under those same rules. Don't reuse these expectations for parent organization keys, which have separate rules.

**Case 7** checks that the parser tolerates `null` in the `group` object of dimensions. Add assertions for the other two causes: a dimension left out of `group_by[]`, and a dimension that doesn't apply to the organization.